**Q: I'm browsing the Anthropic Terraform provider and found `anthropic_beta_claude_tag_slack_workspace`. What does that resource stand for?**

It stands for a Slack workspace that your Anthropic organization has connected. The connection can be to the workspace itself or through its Slack Enterprise Grid. The resource covers the settings that the workspace stores for Claude Tag or, with `include_inherited`, the settings that apply in it. These two views can differ, because a setting that the workspace does not store is inherited.

The resource belongs to the Anthropic Terraform provider, whose only official source address is `anthropics/anthropic`. The provider is in public beta, and Anthropic notes that breaking changes may require updates to your configuration as development continues.